**Sharing a Claude Code artifact**

A Claude Code artifact (a live web page published from a session to claude.ai) starts out visible only to the person who created it, and it remains that way until it is shared. Sharing happens from the header of the artifact's page in the browser. There are three levels of visibility: keep the page private, share it with your organization, or publish it to a public link. Artifacts are available on Pro, Max, Ultra, Team, and Enterprise plans, with further requirements.